A support bot on the Claude API and a log-analysis agent on the Claude API may both run for hundreds of turns, yet need different things. If the bot simply has to keep going as its history grows, the usual answer is server-side compaction, the primary strategy for most use cases. If the agent's developer wants to say exactly which kind of content disappears, for example only old tool output, that finer control comes from context editing, a beta feature.